Volunteers who run a community book club asked Rosalind for moderation tools in their Windows app: a participant list, a way to throw out someone disruptive, and a way to hand the host role to another member.

The Zoom Video SDK for Windows splits this between two objects reached from the root. The session object, from `getSessionInfo()`, supplies the people: `getMyself()` returns the local user and `getRemoteUsers()` returns the other participants. The user helper, from `getUserHelper()`, acts on them: `removeUser(user)` kicks a user and `makeHost(user)` makes one the host.

```cpp
sdk->getSessionInfo()->getMyself();
sdk->getSessionInfo()->getRemoteUsers();
sdk->getUserHelper()->removeUser(user);
sdk->getUserHelper()->makeHost(user);
```

Rosalind builds her list from the first two calls and passes the chosen user to either of the last two. The paths are listed in the Zoom plugin's singleton hierarchy guide in anthropics/knowledge-work-plugins.